**Package extras of `anthropic` across the 0.x to 1.x upgrade**

An extra is the bracketed suffix on a Python requirement that selects optional dependencies. The `anthropic` Python SDK for the Claude API has the extras `anthropic[bedrock]`, `anthropic[vertex]` and `anthropic[aiohttp]`, and all three are unchanged between 0.x and 1.x. In a requirements file, the bracketed part stays as written while the version specifier moves to the new major version:

```text
anthropic[bedrock]>=1,<2
```